To archive an organization's API key, mark it inactive, or set it to active, a developer calls the Claude API's beta Update API Key endpoint, `POST /v1/organizations/api_keys/{api_key_id}`, with the key's ID in the path. The desired state is written as one of the strings `"archived"`, `"inactive"` or `"active"`, which are the only non-null values allowed. The body field that carries it is `status`:

```json
{"status": "archived"}
```